**New to this: why can only the people I listed as test users link my app?**

Your OAuth app isn't live yet. Until it is, Linked billing (a beta feature of Claude Platform OAuth) lets only the people on the app's **Test users** list link it. You first try the flow on a test customer, which is a second Claude organization of your own, and confirm in the Claude Console that it's linked and that it paid for your requests.

When that test works, publish the app so that your customers can link it. Before they do, add guidance to your product on who can approve and what you bill them for. As a Beta Service, its endpoints, parameters and behavior can change.